**Three executives on Millennium's digital risk analyst: a comparison**

When Anthropic announced on August 6, 2026 that it was co-developing a digital risk analyst, an AI teammate for risk managers, with the investment firm Millennium, three executives commented. One works at Millennium and two work at Anthropic.

| Speaker | Role | Main theme |
|---|---|---|
| Vlad Torgovnik | Chief Information Officer, Millennium | Human judgment |
| Belinda Neal | Managing Director, Financial Services, Anthropic | Trust |
| Peter Nolan | Head of Asset and Wealth Management, Anthropic | Capability and time saved |

Torgovnik spoke for the customer. In his view the work with Anthropic demonstrates how AI is driving innovation in core parts of Millennium's business "while keeping human judgment at the center of decision making."

Neal began from what the industry demands: "Financial services requires AI that people can trust in complex, demanding environments." She said Anthropic's work with Millennium's risk teams will show how AI can inform the analysis that the firm's risk managers make every day.

Nolan's remarks were the most specific about function. "Claude can reason through risk positions, explain daily changes, and carry what it learned into the next question," he said, without naming a model version. He added that Millennium's risk managers will use frontier intelligence to deliver automated recommendations, with the goal of saving valuable time.